At a podcast network, the show-notes agent is started from a Python service, and an engineer wants a shell script that lists recent sessions without installing anything. He copies over the API key and the version header and asks why the Python code never seemed to need more.

The Python code did send more. Claude Managed Agents is in beta, and its endpoints require a third header that the SDK attaches automatically. A raw HTTP script has to include it explicitly:

```
anthropic-version: 2026-10-21
Authorization: Bearer <key>
anthropic-beta: managed-agents-2026-04-01
```

The SDK adds that value for every call under `client.beta.agents`, `client.beta.environments`, `client.beta.sessions`, `client.beta.vaults`, `client.beta.deployments` and `client.beta.deployment_runs`, so the service needs no change. The script should not reuse the value for memory stores. Those endpoints use `agent-memory-2026-07-22` instead, and a memory store request with both beta headers returns a 400.